Saved logins, the beta feature that lets Claude sign in to websites with a stored username and password, work in Claude on the web, Claude for Mac (macOS 15 or later), Claude for iOS, and Claude Duet, except in the Android and Windows apps. Claude can use them in the cloud browser and in the built-in browser in Claude for Mac. They don't work yet in Claude for Android, Claude for Windows, or Claude in Chrome. The rollout is gradual, on Pro, Max, and Ultra plans in the US.